Typing `!` before a shell command in Claude Code's input box makes Claude Code run the command directly and add it to the session. Bash handles these commands by default, while a Windows machine without Bash available defaults to PowerShell. To choose for yourself, set the string key `defaultShell` to `"bash"` or `"powershell"` in a user, project, local, or managed settings file. Choosing `"powershell"` takes effect only if the PowerShell tool is turned on.